An alert fires at a company whose app answers contractors' questions about a long building code. Its home-made check assumes that the code text was dropped whenever the reported input looks tiny, and this call reported 50 tokens.

Nothing went missing. The app uses prompt caching on the Claude API, which reuses a stored prompt prefix, and `input_tokens` counts only what follows the last cache breakpoint, here the contractor's short question. The full `usage` for the call reads:

- `cache_read_input_tokens`: 100,000, the building code retrieved from the cache
- `cache_creation_input_tokens`: 0, as no new content was written
- `input_tokens`: 50, the question

Claude processed 100,050 input tokens in total. A very small `input_tokens` value is normal when caching works well, so the check should compare the sum of all three fields with the expected prompt size.